# Code review: a retry helper for Claude API calls

A pull request added this Python function to decide which failed Claude API responses get sent again:

```python
def should_retry(status):
    return status in (404, 429, 500)
```

**Comment 1: remove 404.** The author's note says a missing model might turn up on a later attempt. The Claude API treats 404 `not_found_error` as non-retryable. It means the endpoint is unknown, the model was not found, or the model is not available to the caller's organization. It sits in the same non-retryable group as 400 `invalid_request_error` (bad format or parameters), 401 `authentication_error` (missing or invalid key), 402 `billing_error` (a payment or billing problem), 403 `permission_error` (this credential is not allowed to do it) and 413 `request_too_large` (size limits exceeded).

**Comment 2: add 529.** Status 500 `api_error`, an Anthropic service issue, is correctly listed. Status 529 `overloaded_error` is missing. It signals that the API is temporarily overloaded, and it is retryable.

**Comment 3: 429 needs a condition.** A 429 `rate_limit_error` has two possible causes, too many requests or a monthly spend cap. Only the first is retryable. As written, the helper would resend requests that are failing on a spend cap.

The revised function separates the two cases:

```python
def should_retry(status, spend_cap_reached):
    if status == 429:
        return not spend_cap_reached
    return status in (500, 529)
```

The argument `spend_cap_reached` is the application's own flag, supplied by the caller, and is not a Claude API field. Every status outside 429, 500 and 529 now returns `False`, which covers all six non-retryable codes.